**Q: I'm going through my web server's access logs to find the MCP Registry's verification hit. What exactly does it send, and how long does it wait?**

During HTTP authentication (`mcp-publisher login http`), the official MCP Registry, which is in preview, makes a plain HTTPS request to your domain:

```text
GET https://<domain>/.well-known/mcp-registry-auth
Accept: text/plain
User-Agent: mcp-registry/1.0
```

Search your logs for the `mcp-registry/1.0` user agent on that path. The time limit is 10 seconds, and it covers the whole request, so your endpoint has to deliver the file inside that window. The Registry expects a `200 OK` whose body is the proof record that the login command prints.